Limiting the files and sites that Claude's commands can reach is the job of sandboxing in Claude Code, and the limit holds only while the sandbox is on. The restriction comes from the operating system, with macOS, Linux and WSL2 as the supported platforms. According to Anthropic's Claude Code for Enterprise page, sandboxing is one of three controls that can be enforced through admin-set managed settings, the other two being permissions and deny rules.